**Why a profile or workload identity is ignored in the Anthropic Rust SDK**

Suppose a developer sets `ANTHROPIC_PROFILE`, or configures a workload identity, or logs in with `ant auth login`, and a program built on the Anthropic Rust SDK uses none of them. One cause is a variable left in the environment. Those three credentials belong to a fallback search that the builder's `build` method performs only in the absence of two variables: `ANTHROPIC_API_KEY` and `ANTHROPIC_AUTH_TOKEN`. If either is set, `build` does not use the search at all, and the named profile, workload identity and active profile are not considered.